The `crm-autopilot` skill, part of Anthropic's small-business plugin, handles deal notes on Salesforce through activity records. Its cleanup checklist reads the `Task` and `Event` records logged against the opportunity. When the current state of the deal needs clarifying, the clarifying note is added as a new `Task` with `Status` = Completed. An existing record is never edited for this purpose.